Before a revenue operations lead rolls out a new data connection to her team, she has two questions. Could the assistant overwrite anything her colleagues have set up in their Draup accounts? And will a junior rep suddenly see data that he couldn't see before? Draup's listing for Draup for Sales, a plugin in the Claude marketplace, answers both. The connector is read only: it retrieves Draup data and never changes anything in the user's Draup account. Access follows each user's Draup subscription and permissions, so what a person can retrieve through the plugin depends on what their own subscription and permissions allow. For her rollout, each rep's existing Draup access sets the limits on what that rep can pull into Claude.